**Textbook passage: the records a Claude Managed Agents client keeps for itself**

A session's events live on the server, but two jobs depend on bookkeeping in the application: showing whether something it sent was processed, and deciding which calls still need an answer after a reconnect.

The first record links local messages to server IDs. A chat interface often renders a message optimistically, meaning before the server echoes it. The echo carries a server-assigned `event.id`, and how to connect the two is application-specific; the return value of `events.send()` and FIFO (first-in, first-out) ordering are the typical choices. With the link in place, the `processed_at` field drives the display. In TypeScript:

```ts
for await (const event of stream) {
  if (event.type === 'user.message') {
    if (event.processed_at == null) onQueued(event.id)
    else onProcessed(event.id, event.processed_at)
  }
}
```

The branch tests the field's value, not how many times the event has been seen. That matters when the pattern is extended to other things the client sends. `user.tool_result`, `user.custom_tool_result` and `user.define_outcome` come back with a timestamp from the start, so an indicator built on the belief that a first sighting is always `null` stays pending for them. A populated `processed_at` on first sight means the event is acknowledged immediately.

The second record lists the calls that the client has begun. After a dropped stream, the client reads the full history with `events.list()`, and old calls pass through its code again. Two kinds must not be started: calls that have a result, and calls that the client's own record marks as started. All remaining calls get an answer. For async tools, separate reconnect guidance applies.